Before a leadership meeting, an engineering director at a game studio has to explain what good it would do to hand the team's coding sessions to an AI company. Her colleagues want to know what the data is actually for.

The relevant arrangement is Anthropic's Development Partner Program, through which eligible organizations voluntarily share their Claude Code sessions. Anthropic names three purposes for this sharing. It helps enhance Claude's coding capabilities across all users, improve Anthropic's models based on actual developer workflows, and advance the field of AI-assisted coding.

She can tell the meeting that the sessions may be used to improve Anthropic's services, including model training, and that the improved coding ability reaches every Claude user. Participation is optional, and accounts on a zero data retention agreement aren't eligible.